**The `inferenceCredentialHelper` key**

`inferenceCredentialHelper` is the Claude Desktop on 3P configuration key that turns on a credential helper, the executable that prints an inference token to stdout. Its value is the helper's full path. The executable should be installed on every device, inside a folder that only administrators can change.

```json
{
  "inferenceCredentialHelper": "/opt/corp/bin/corp-cred-helper"
}
```